**Beta sent, `display` set to `"updates"`, yet some tool calls from `claude-opus-5-6` have no note, and once the note showed up as plain text. What did I misconfigure?**

Probably nothing. The `thinking.display: "updates"` setting on the Messages API (in beta, enabled by `thinking-display-updates-2026-08-18` on each request) fills in the progress updates that exist. It doesn't guarantee one per call. Claude Opus 5.6 can skip an update, or write a short remark as a text block instead, and your app has to cope with both.

Let a tool call render with no note in front of it, and display text blocks as well as thinking blocks that have text. To get more updates, say in the system prompt when you want them. Fewer are written at higher effort and in long chains of calls.